**How do I kill a public link to a Claude chat, and does that wipe it everywhere?**

Shared a chat publicly, regret it. How do I take it back completely?

You can switch off a Claude public link (a Free, Pro, Max, and Ultra plan feature) whenever you like, in either of two places: open the chat's "Share" menu and set it to Private, or go to Settings > Privacy and look under Shared chats. The link stops working immediately.

That may not take it back completely, however. Turning sharing off only disables the link on claude.ai. If somebody already copied the text, took screenshots, or archived the page, those versions aren't removed.